**Q: Login through our Claude apps gateway succeeded, so that proves the Bedrock credentials are fine. Can I call the setup done?**

Not yet. Send a prompt from the signed-in Claude Code session first. The upstream is the model provider that the Claude apps gateway forwards requests to, and for Amazon Bedrock and Google Cloud's Agent Platform, instance credentials resolve on the first request. A successful `/login` shows that the developer could authenticate through your identity provider, but it leaves those upstream credentials untested. The prompt is what makes the gateway resolve them and call the provider, so treat it as the last step of verifying a new deployment.